**`StreamError::Event`, `Timeout` and `Connection` in the Rust SDK**

`StreamError::Event(error)` matches an error event delivered inside a Claude API stream. `StreamError::Timeout(error)` matches a client timeout in mid-stream, where the SDK stopped waiting, and `StreamError::Connection(error)` matches a mid-stream connection failure. The last two have counterparts for a failed call: `CallError::Timeout(error)` and `CallError::Connection(error)`.

```rust
match stream_err {
    StreamError::Event(error) => { /* error event */ }
    StreamError::Timeout(error) => { /* stopped waiting */ }
    StreamError::Connection(error) => { /* connection failed */ }
    _ => {}
}
```